# Style guide for authors of Inference hooks policy rules

These conventions govern rules added to an AI security server, the endpoint that judges requests under Inference hooks. The feature is offered only to Claude Enterprise organizations.

**1. Match within a line.** Avoid patterns tied to the start of a line or stretching over several lines. With async tools, an application can answer a tool call immediately and deliver the real output later, both as `tool_result` blocks. The API can insert short text for Claude, such as a header in a result or a prefix on each line of late output, and anchored patterns can miss that output.

**2. Scan three block types.** A document rule reads `attachment`, `text`, and `tool_result` blocks. When Claude receives only an attachment's path, tool output is the sole place where any of the file's text shows up.

**3. Never rest a security-critical rule on `source` alone.** `source.application` identifies the product (`claude-ai`, `claude-code`, and `cowork` are common), and `source.client` gives the app kind (`"mobile"`, `"desktop"`, `"web"`, `"cli"`, `"ide"`). Both can come from the app's own report, which Anthropic doesn't verify.

**4. Record the group names a rule uses.** `actor.groups` lists one object per group with its `name`, covering claude.ai groups and identity-provider groups, and an empty list means no membership. A name match hits all groups with that name and lapses after a rename.

**5. Try the rule on a large request.** Transcripts arrive untruncated, usually below about 10 MB and at most 64 MiB. Defaults such as 1 MB for nginx `client_max_body_size` or 100 kB for Express `express.json()` reject such bodies before any rule runs. That counts as a webhook failure, and with **Allow the request** failure handling the prompt goes to the model uninspected.